**How long can a session name be for Managed Agents on Bedrock? And can I blank it out with null?**

The field you want is `title`, the human-readable session title, set through the beta Update Session endpoint for Claude Managed Agents on Amazon Bedrock (`POST /anthropic/v1/sessions/{session_id}`). It's a string of at least 1 and at most 500 characters. Null won't blank it: sending `"title": null` leaves the current title unchanged. An empty string isn't a valid way to erase it either, because the minimum length is 1. To rename a session, send the new text:

```json
{
  "title": "Claim 2291"
}
```